A city's recycling helper adds the resident's collection zone to each question, offers Claude a pickup-date lookup tool, and retries failed calls. For the eval, a developer wrote a short script that sends the same system prompt to the same model and skips the rest.

That script measures something residents never use. Under the claude-api skill's approach to evals, the runner must not reconstruct the Claude API call from the system prompt and model string. The eval has to exercise everything between "input arrives" and "Claude is called": retry logic, tool wiring, context assembly and whatever else the app does there.

Here, a bug in the zone lookup or the tool hookup would go unseen. The runner should invoke the app itself, through its real entry point, its production endpoint with test or mock user IDs, or a thin test-mode wrapper.